**Q: Our agents already use short-lived tokens. What's the next step up for service-to-service auth?**

Mutual TLS with certificate pinning. In Anthropic's guide "Zero Trust for AI agents", this is the Enterprise tier for service authentication, and Enterprise is the level that most organizations with significant deployments should target. The guide lists three implementation steps. First, require validation of both the client certificate and the server certificate, so each side of the connection proves its identity. Second, pin the expected certificates to prevent man-in-the-middle attacks. Third, implement certificate transparency monitoring. Because each tier in the guide builds on the one before it, moving to Enterprise strengthens your existing Foundation controls instead of replacing them.